**Glossary: terms in the Canopy build plan**

The entries below follow the definitions in `prompts/canopy/BUILD_PLAN.md`, the specification for the Canopy project management app in Anthropic's archived riv2025-long-horizon-coding-agent-demo repository.

**Abstract syntax tree (AST).** The structure into which a tokenized filter query is parsed. Canopy evaluates the AST against issue objects.

**Default statuses.** Four are defined: To Do, In Progress, In Review and Done. In Review has no category of its own and falls under In Progress.

**Epic.** A large body of work that spans multiple sprints and contains child stories, tasks and bugs. Its progress comes from those children. Epics are color-coded, appear on the Roadmap timeline and can have due dates.

**Filter parser.** The component that tokenizes a query string and builds the AST. It must cope with field comparisons, AND/OR/NOT, parentheses and dates. The plan leaves the implementation open between a parsing library and a simple recursive descent parser.

**Issue type.** One of five kinds of issue: epic, story, task, bug or subtask.

**Relative date.** A date in a filter query written like `-7d` or `today`. Absolute dates are supported as well.

**Status category.** One of three groupings of workflow statuses. To Do means work has not started, In Progress means it is actively being done, and Done means it is complete.

**Subtask.** A breakdown of a parent story, task or bug, completed in simple checkbox style and counted toward the parent's progress. A subtask cannot have sub-tasks of its own.